An auditor spots two consolidation rules in TRES Finance that target the same wallet and token and asks whether a single entry could end up under either rule unpredictably. Two rollup rules on the same wallet, asset key, platform and direction with non-disjoint filters can indeed claim the same sub-transactions. The `tres-rollup-rules` skill in the TRES Finance plugin for Claude Code says this is not fatal: the engine processes rules deterministically by id (primary key), so a shared sub-transaction is always claimed by the same rule. The skill prefers non-overlapping rules, but it treats overlap with another candidate or with an Active or Pending rule as a note in the report rather than a blocker. It adjusts only if the user prefers cleaner separation and never drops a candidate on overlap alone.